After several rounds of prompt rewrites, the Claude chatbot for an electric car charging network still struggles. It is slow because it carries every charger manual, it cannot tell drivers their current balance, and it sometimes names rival networks. The developer asks what comes after better wording.

For complex scenarios, there are common strategies beyond standard prompt engineering techniques and guardrail implementation strategies. Three match these symptoms:

- **Slowness from long context:** Retrieval Augmented Generation (RAG) retrieves only the information relevant to the current query, which reduces long context latency.
- **Missing live data:** tool use integrates real-time information such as account balances, for which embedding-based RAG is not sufficient.
- **Unwanted content:** stronger input and output guardrails add steps such as input validation, harmlessness screens and a competitor mention filter.